A negative amount written as ($1,234), table numbers aligned to the right, and citations for where data came from mark a Finance document under the sample brand rules of Acme Corporation, a made-up company. A Legal document is instead numbered 1.0, 1.1, 1.2, carries document control information, and gets a "Confidential" watermark when one is needed. Both sets of rules are listed under Department-Specific Guidelines in REFERENCE.md, a file of the applying-brand-guidelines skill in Anthropic's claude-cookbooks GitHub repository.